`rbac_groups.delete`, under `client.beta.organization` in the Anthropic Python SDK, takes a Claude Enterprise group ID and sends `DELETE /v1/organizations/rbac_groups/{rbac_group_id}`. The Enterprise Admin API key must carry `write:rbac_groups`.

```python
client = anthropic.Anthropic()

deleted_group = client.beta.organization.rbac_groups.delete(
    "rbac_group_01UvWxYzAbCdEfGhIjKlMn"
)
print(f"id: {deleted_group.id}")
```

The response contains the group's `id` and `type: "rbac_group_deleted"`. Former members stay in their organizations but lose the permissions of the group's roles and any group spend limit. A `scim` group, provisioned by the identity provider, produces a 400 and remains in place.